**I've used the Claude Console for ages, and since the navigation changed I can't find a page under the name I remember. Did any names change, or am I just missing it?**

It may well have a different name now. When Anthropic introduced the Claude Console's new navigation, a few pages were renamed or merged, so a page you knew could carry a new label or be combined with another page. The layout around it changed as well: pages now sit in sidebar sections, such as Messages and Agents, each with its own short menu, where they used to form one long scrolling list. Try the menu of the section that best fits the page you want, keeping in mind that its label may differ.